The customer-managed key is one of three steps to weigh when planning Enterprise Frontier Safeguards (beta) on Claude Platform on AWS. The other two are getting access for the organization and using customer-owned storage, and neither of those can be skipped. The key can be. If you do attach one, the attachment is permanent, some features are turned off, and Access Transparency, which records Anthropic personnel access to covered data, can be turned on permanently.